**A service account was archived outside Terraform, and now my plan errors out. When the same thing happened to another resource, I just got a warning. What's different?**

The resource type and your credential together explain it. Normally, when an object is deleted or archived outside Terraform, the Anthropic Terraform provider's next plan warns that the object is gone and proposes to create it again. That's the behavior you saw the first time.

Three kinds of resources have an exception: service accounts, workspace service accounts, and federation resources. For these, a federation profile or login that lacks the `org:admin` OAuth scope gets an error instead of the warning. Check whether your plan ran under such a credential.